One document can turn up on more than one platform during a search for brand materials. Tracking source URLs detects the repeat, and the most recently updated version is the one to prefer. Notion AI Search adds a wrinkle, since its federation returns results from other connected platforms, and noting those results avoids searching twice. These instructions to Claude come from the discover-brand skill of Brand Voice, Tribe AI's plugin for Claude Cowork.